**Before shipping, I'd like to be sure I've considered every error code my Claude API calls might produce. I've been waiting for them to show up in logs. Better way?**

Open the doc comment of each SDK method you call. It names the class or constant for every error code that method can return, which gives you a checklist per call. If you want the complete set of codes across the API, see `ErrorDetails` in the API reference.

When you know a class name but not where to import it from, search for that name in the SDK's own code. Error-code classes might not all share a namespace, so the location of one, like Java's `com.anthropic.models.EnforcedSpendLimitReachedException`, doesn't guarantee where the next one is. Place each new branch ahead of broader ones, such as a branch for an HTTP status.